Paying about 59% of the usual cost per task meant giving up about 7 points of score on Anthropic's SWE-bench Pro coding subset. That was Claude Sonnet 5.5 with the effort parameter, which controls how much it thinks, calls tools, and verifies itself, lowered from its default `high` to `medium`. The gap was wider on Anthropic's internal agentic-coding benchmark: 77.8% at `high` and 62.7% at `medium`. For long-horizon coding with a reliable failure signal such as tests, the way to recover a saving is to start at a low setting and re-run failures at higher effort.